**Q: Which TRES export surfaces tax-loss harvesting candidates?**

Cost Basis Stack Per Wallet, report type `COST_BASIS_STACK_PER_ACCOUNT`. In the TRES Finance plugin for Claude Code, the analysis playbook of the `tres-report-analyzer` skill instructs Claude to pull the top 5 lots by unrealized loss from that report's `raw_data` tab and treats them as tax-loss harvesting candidates.

The checklist also asks for the total lot count, total cost basis, total unrealized gains, the top 5 lots by unrealized gain, and the oldest lots by Purchase Date. It has Claude check whether any lots carry impairment and report the total impairment amount, then break the lots down by Cost Basis Method (FIFO, LIFO, etc.).